Lucía usually brings claims on behalf of her company rather than defending them. Today the other direction applies: someone is demanding her company's own records, and she wonders whether her Claude setup, configured for plaintiff work, will frame the problem correctly.

The subpoena-triage skill in Anthropic's claude-for-legal repository (litigation-legal plugin) describes itself as inherently defensive. A subpoena has been served on the recipient, so the posture is respond, object or comply. The skill has Claude read the `## Side` section of the practice profile. Even when the default side there is plaintiff, the framing stays "subpoena served on us, how do we respond", because plaintiffs also commonly receive witness subpoenas and third-party requests for their own records. For defense users, the framing matches the default.

If a matter's posture differs from the user's default side, the skill tells Claude to prompt the user to confirm posture before proceeding.